`client.messages().create(&params)` sends a message request in the beta Anthropic Rust SDK for the Claude API. Its params come from `MessageCreateParams::new`, whose arguments are the model first, the messages second and `max_tokens` third. The reply's text is read with `message.text()`.

```rust
use anthropic::Client;
use anthropic::types::messages::{MessageCreateParams, MessageParam};

#[tokio::main]
async fn main() -> anthropic::Result<()> {
    let client = Client::from_env()?;

    let params = MessageCreateParams::new(
        "claude-opus-5-6",
        [MessageParam::user("What is the capital of France?")],
        16000, // max_tokens
    );
    let message = client.messages().create(&params).await?;
    println!("{}", message.text());
    Ok(())
}
```